Four jobs sit on a translation agency's roadmap for its Claude API assistant: look up availability for 20 freelancers, trim a huge glossary export to relevant terms, search past projects repeatedly for similar texts, and have a client approve each phrase in turn. Which of them belong in a script?

Programmatic tool calling lets Claude call tools from code in a code execution container (`code_execution_20260120` or later). The first three jobs match its strong fits. Fan-out or parallel operations over many items qualify, such as looking up 20 records or checking 50 endpoints. Large tool results qualify when they can be filtered, aggregated or summarized before reaching Claude's context. Agentic search and retrieval qualifies when iterative querying and result filtering dominate the work. The approval job is a weak fit, because tools that need immediate user feedback between calls do not suit it.